**`getAccessToken` in the Zoom plugin**

`getAccessToken` is a helper in the Zoom plugin's user-and-meeting example, in Anthropic's knowledge-work-plugins repository, that obtains a Zoom Server-to-Server OAuth token. It base64-encodes `ZOOM_CLIENT_ID:ZOOM_CLIENT_SECRET` for an `Authorization: Basic` header and POSTs a null body to Zoom's token URL, with `grant_type=account_credentials` and the `ZOOM_ACCOUNT_ID` value in the query string. The token is read from `access_token` in the response.

```javascript
async function getAccessToken() {
  const credentials = Buffer.from(
    `${process.env.ZOOM_CLIENT_ID}:${process.env.ZOOM_CLIENT_SECRET}`
  ).toString('base64');

  const response = await axios.post(
    `https://zoom.us/oauth/token?grant_type=account_credentials&account_id=${process.env.ZOOM_ACCOUNT_ID}`,
    null,
    { headers: { 'Authorization': `Basic ${credentials}` } }
  );

  return response.data.access_token;
}
```